**Q: I keep skills in a shared repo and attach it with `--add-dir`. I assumed I'd still have to copy the skills into my main project for Claude Code to see them. True?**

A: Copying them stopped being necessary with Claude Code 2.1.32, released on February 5, 2026. That version began automatically loading skills from additional directories, meaning the folders you attach with the `--add-dir` flag. The location matters: the change covered skills defined in `.claude/skills/` inside the added directory. So if your shared repo keeps its skills under `.claude/skills/` and you pass that repo to `--add-dir`, Claude Code 2.1.32 or later loads them automatically.